**Should I turn off Windows PATH import to fix Node for Claude Code in WSL?**

*nvm is loaded in my WSL shell, yet Windows paths still win, and my npm-installed Claude Code suffers for it. I was planning to set `appendWindowsPath = false`, or just remove Node from Windows. Good idea?*

Avoid both. Setting `appendWindowsPath = false` disables Windows PATH importing, and that breaks your ability to call Windows executables from WSL. Uninstalling Node.js from Windows is also something to avoid if you use it for Windows development.

When nvm (the Node version manager) is already loaded and Windows paths still take priority, put the Linux Node directory at the front of your PATH explicitly:

```bash
export PATH="$HOME/.nvm/versions/node/$(node -v)/bin:$PATH"
```

This applies to Claude Code installed with `npm install -g` inside WSL, not to the native installer.